**Do a lead agent and its helpers have to share one Claude model, or can I mix them?**

You can mix them. The feature for this is multiagent orchestration in Claude Managed Agents. You configure one orchestrator agent, which is the lead, along with the subagents it is able to call, and every one of those agents gets its own model setting. That per-agent choice is what makes the orchestrator strategy possible: a frontier model plans, dispatches and synthesizes, while lower-cost models do the bulk work. One pairing Anthropic measured this way was Claude Opus 5.5 orchestrating Claude Sonnet 5.5 subagents. The strategy fits work that fans out across genuinely independent files, documents or cases.